**`notify_when_idle` on Claude Code's `SendMessage`**

`notify_when_idle` was added to cross-session `SendMessage`, the means by which Claude Code sessions message each other, in Claude Code 2.1.236. It asks another Claude Code session on the same machine to send one notice the next time that session goes idle. The feature is opt-in and one-shot, and it involves no polling. The 2.1.236 changelog lists it for macOS and Linux.